**Q: So I built an Agent Skill for a process with several stages, and it mostly works, but sometimes the agent jumps ahead and misses one. The annoying part is that later stages rely on earlier ones. Any trick for this?**

Put an explicit checklist in the skill's instructions. A checklist helps the agent keep track of where it is in a multi-step workflow and avoid skipping steps. It is especially useful in your situation, where steps have dependencies, and also when the workflow has validation gates, points where the work has to be checked before the agent continues. List every stage as its own item, in order:

```markdown
Progress:
- [ ] Step 1: Analyze the form (run `scripts/analyze_form.py`)
- [ ] Step 2: Create field mapping (edit `fields.json`)
- [ ] Step 3: Validate mapping (run `scripts/validate_fields.py`)
```